**Could someone show a complete call for putting a Notion token in a vault, locked to Notion's API host?**

This Python SDK call adds an `environment_variable` credential to an existing Claude Managed Agents (beta) vault, the collection of credentials for one end user:

```python
env_credential = client.beta.vaults.credentials.create(
    vault_id=vault.id,
    display_name="Notion API key for sandbox",
    auth={
        "type": "environment_variable",
        "secret_name": "NOTION_API_KEY",
        "secret_value": "ntn_your-secret-here",
        "networking": {
            "type": "limited",
            "allowed_hosts": ["api.notion.com"],
        },
        "injection_location": {"header": True},
    },
)
```

`secret_name` is the variable name in the sandbox, `allowed_hosts` restricts substitution to `api.notion.com`, and `injection_location` restricts it to headers. Although only `header` was sent, the response lists both fields with resolved values: `header` is True and `body` is False. The session's environment must also allow that domain, and this credential type isn't yet supported with self-hosted sandboxes.